Before a tooling review, a platform engineer named Aiko has to sort her organization's Claude Code add-ons by where they come from. She has been guessing from names and maintaining a lookup table by hand, which fails whenever a name is hidden.

Claude Code already labels each plugin's origin. The `claude_code.plugin_loaded` OpenTelemetry event, logged once per enabled plugin when a session starts, carries `plugin.scope`, the plugin's provenance category. It takes one of five values:

- `"official"`
- `"community"`
- `"org"`
- `"user-local"`
- `"default-bundle"`

Aiko can group `plugin_loaded` events by `plugin.scope` in her monitoring backend and retire the lookup table. This matters because `plugin.name` reads `"third-party"` for plugins outside the official marketplace and built-in bundle unless `OTEL_LOG_TOOL_DETAILS=1` is set. To receive the events, she needs `CLAUDE_CODE_ENABLE_TELEMETRY=1` and a logs exporter such as `OTEL_LOGS_EXPORTER=otlp`.